Eight named patterns describe how runtime options can interact dangerously: feature collision, limit bypass, split enforcement, mode crossover, precedence override, normalization override, master-switch shadowing and fallback downgrade. Claude checks for all of them when it audits a program's config file and CLI options under the Configuration Interaction Audit, part of the Claude Security plugin's attack-surface-analysis skill for Claude Code.